**Pull request review: edits to the old Kubernetes values files**

*Product:* self-hosted Claude Managed Agents. *Target:* release 0.18.0, the one that ran before our upgrade.

*Author's description:* "This checks in the pre-upgrade server and sandbox values files. I removed the group role that we revoked last week and updated the credential that we replaced."

**Approach: agreed.** Starting from the pre-upgrade files is correct, since the old server won't start if it finds a setting from a later release. The two edits are also right, because old files can give back access that was taken away later. Four items are still missing.

**Blocking: `auth.issuers`.** The file holds the pre-upgrade sign-in issuers. Put in the current value. With the stale one, a person might be able to pass as someone else. If we used workload authorization grants, their separate rollback rules would apply too, because a rollback can lose grant credentials or revive removed access.

**Blocking: egress gateway.** We turned it on after the upgrade, and these files have it off, so sandboxes would get their earlier network access back. Turn it on here. We added TLS for the gateway later as well, and that has to be undone while the new release is still running.

**Blocking: `server.resources.limits.memory`.** Repeat the server's present memory limit here. A session that has outgrown the old release's limits ends permanently at its next turn. (A Docker Compose deployment would set this on the server's service in the old `docker-compose.yml`.)

**Blocking: session size.** We raised `limits.max_event_read_bytes` and `limits.max_model_request_bytes`, so copy both values for the same reason. This applies to 0.18.0. A target of 0.16.x or earlier would skip it, because those releases don't start with either setting.